An account manager at a logistics firm logs in to Claude and sees a notice about a workflow from a coworker that is already active, though he never switched anything on. A week later the same item is off again. Both events are expected on Claude Enterprise plans.

The item is a skill, a bundle of instructions and knowledge for Claude. When a colleague shares one directly with you on Enterprise, it can arrive turned on, provided it passes Anthropic's automated checks. The notice offers two buttons: "Turn off" to disable it and "View" to look at it. Should the skill change afterward, it may switch off until you review it and turn it back on, so the manager reviews the updated version and re-enables it if he still wants it.